**Why do I sometimes miss the first events of my Managed Agents session?**

*I send the user message, then connect to the stream. Doesn't the stream replay from the beginning?*

It doesn't replay. A Claude Managed Agents (beta) session event stream provides real-time updates as the agent works, but it delivers only the events emitted after the stream opens. With your ordering, anything the session emits between your send and your connection never appears on that stream. That is a race condition, which fits the intermittent symptom. Reverse the two steps: open the stream first, and send your `user.message` event once it's open.